**Keeping relaunch and re-check settings in the console when devices use a proxy**

*I run Claude Desktop through the Enterprise Admin Console, and I keep a small MDM profile only because of our network proxy. I really don't want to maintain relaunch timing in that profile too. Is there a way to have the console stay in charge of it?*

Yes. Add `forceLoginOrgUUID` to the managed profile that holds your network proxy keys. With it in place, you keep both `relaunchEnforcementHours` and `configRecheckIntervalMinutes` in the Enterprise Admin Console. Without it, a device whose profile has only proxy keys ignores the console's `relaunchEnforcementHours` and uses 24 hours. Be aware of the second effect before you deploy: `forceLoginOrgUUID` also limits sign-in on that device to your organization.